To diagnose refused requests, a developer at a wedding-planning service has been trying one credential after another until something works. Claude's Compliance API already explains the refusal. A call that exceeds the key's scopes (its granted permissions) returns a 403 whose body names both sides:

```json
{
  "error": {
    "type": "permission_error",
    "message": "Missing required scopes. Got: ['read:compliance_activities'] Needed one of: ['read:compliance_user_data', 'read:org_audit']"
  }
}
```

`Got` lists the scopes that the key carries, and `Needed one of` lists the scopes that the endpoint accepts. Here the key can read the Activity Feed, but the endpoint wants `read:compliance_user_data` or `read:org_audit`. On the delete endpoints the wording is `Needed: [...]`, so any text matching should handle both forms. Compliance Access Key scopes are immutable, which makes the fix a new key with a suitable scope.